By default, a file check is given twice as long as a prompt or tool call check: 10,000ms against 5,000ms. These limits bound the exchange with the AI security server in Inference hooks, a Claude Enterprise-only feature in which Anthropic asks that server to allow or deny. An administrator can set either limit between 1 and 10,000ms, so the file default is already at the maximum. The shorter default belongs to the verdict timeout, which tool call frames share, and the longer one belongs to **File verdict timeout (ms)**.